**I opened a finished Claude Managed Agents session in the Console hoping to replay how a message streamed in piece by piece, but I can't find it in Deltas. Why?**

The **Deltas** view covers messages that streamed while the page was open, so a message that streamed before you loaded the page falls outside it. To watch deltas, have the session open in the viewer while the agent is working. Deltas belongs to the **Events** tab of the Inspector, the side panel toggled with `d` in the Console session viewer (Developers and Admins only). For a finished session, that tab still lists the raw events in server order, with the JSON for each event.